**A blank summary and a refusal, together**

During a long exchange about garden infestations, a pest-control advice app receives a response with `stop_reason` `"refusal"` and a `compaction` block whose `content` is `null`. The app stores chats as message threads on the Claude API (beta header `message-threads-2026-08-12`) and sends the threshold compaction edit `compact_20260112` (beta header `compact-2026-01-12`).

The `null` means that input tokens reached the trigger and the API stopped without writing a summary. `stop_reason` is normally `"compaction"` in this case; `"refusal"` shows that safeguards blocked the summary.

Nothing from that request was stored, so the usual procedure for a refusal on a message thread doesn't apply. Handle it as a missing summary. Since an identical request might be refused again, write your own summary (only if no async tool call is running) or send the full conversation without `thread`.